`thinking.block_binding` is a request field that a filtering proxy has to let through to the Claude API after self-hosted Claude Managed Agents is upgraded from 0.16.0 or earlier. The `anthropic-beta` header needs the same permission. With either one blocked, model calls from the new release can fail. An operator who is unable to allow them on the proxy should turn off earlier thinking instead.